OpenTelemetry event export is the condition for logging hook decisions in Claude Code. Hooks are scripts that allow, ask about, or block an action before Claude takes it. Once OpenTelemetry events are exported, Claude Code can log the allow and block decisions with a timestamp. There is one gap: older builds leave no record when a managed hook, one defined in managed settings, refuses a direct tool call.